Before any of an owner's email has been read, the business's website already holds real copy written in the owner's own hand. For that reason, the vocabulary a company uses for its own work on its site goes straight into `shared/voice-profile.md` in Anthropic's Small Business plugin. Gathering that wording is one of the extraction tasks that the smb-onboard skill assigns to Claude during website research.